**One store per device, however the add-in was installed**

Users often run several Claude for M365 installs over time: one from a per-app store listing, another sideloaded by their enterprise, a third from a custom manifest aimed at the organization's own cloud. On one device these do not get separate storage. They share a single store, because a browser assigns storage by address and each install loads from the same one, `https://pivot.claude.ai`.